**Q: Need an example: web search tool in the Python Agent SDK, marked as not changing anything but reaching outside systems.**

Import `tool` and `ToolAnnotations` from `claude_agent_sdk`, the Claude Agent SDK package for Python, and set two hints in the `annotations` argument of the decorator:

```python
from claude_agent_sdk import tool, ToolAnnotations
from typing import Any


@tool(
    "search",
    "Search the web",
    {"query": str},
    annotations=ToolAnnotations(readOnlyHint=True, openWorldHint=True),
)
async def search(args: dict[str, Any]) -> dict[str, Any]:
    return {"content": [{"type": "text", "text": f"Results for: {args['query']}"}]}
```

`readOnlyHint=True` says that the tool does not modify its environment, and `openWorldHint=True` says that it interacts with external entities. The handler body is a placeholder that echoes the query. Annotations are behavioral hints, so clients shouldn't use them for security decisions.